# Worked example: predicting the spans of one turn

Before opening a trace, it helps to work out what the trace should contain. This example follows one turn of a Claude Managed Agents session (beta, header `managed-agents-2026-04-01`) that has async tools and emits OpenTelemetry spans. A span is a timed record of an operation, and a child span is nested under a parent span.

**What happens in the turn**

1. The session is `running`. A script makes calls A and B. The API runs both, and both have events. While B runs, a model request is in progress.
2. The script also makes call C, which has no event.
3. The session goes idle at `requires_action`, and the developer responds.
4. The session is `running` again. The API runs call D, which has an event, and then the turn ends.

**How many turn spans are there?** Two. Each turn span covers a single period of `running`, and the idle time at `requires_action` splits this turn into two such periods.

**Where do A, B and D go?** For a call that the API runs, the parent is the turn span in which the call runs. A and B are children of the first turn span, and D is a child of the second.

**What is absent?** The script leaves no span, so it can't appear as a level between the turn span and its calls. Call C is absent too, because a call without an event has no span.

**Is B's timing an error?** No. B's span shares time with a model request, and the span of a call that the API runs is allowed to overlap model requests.

| Item | In the trace |
| --- | --- |
| Turn | Two turn spans |
| A, B | Children of the first turn span |
| D | Child of the second turn span |
| Script, C | No span |